The breakdown-diagnosis skill, part of Anthropic's Claude for Manufacturing plugin, opens its workflow with a step called "Capture the event." Four things are recorded: the asset, the time it went down, the symptom as the technician describes it, and any fault codes the machine is showing. The instruction to Claude at this stage is to keep the technician's own words. A symptom is not to be translated into a cause during capture.